Jonas maintains a small invoice-search tool that other people's apps launch. Bug reports say it lingers after the host app is done with it and always has to be killed. His read loop treats an empty read as "nothing yet" and keeps looping.

The tool is a Model Context Protocol (MCP) server on the stdio transport, running as the client's subprocess and reading JSON-RPC from standard input. Specification version 2026-07-28 says servers SHOULD exit promptly when their standard input is closed or reads return end-of-file. A closed `stdin` is the primary graceful-shutdown signal, and it is the only portable one: POSIX signals such as `SIGTERM` are not available on Windows.

Jonas changes the loop so that end-of-file ends the program. Honoring that signal reduces the need for clients to terminate his server by force.